**`quota_auto_resume_fired` and `quota_auto_resume_stale`**

`quota_auto_resume_fired` is a Claude Code `Notification` hook type that fires when Claude Code continues your task after a claude.ai usage limit paused it. That happens at the reset, or sooner when something you do in Claude Code during the wait makes usage available again, such as adding usage credits, upgrading your plan, or switching models, subject to a model-setting exception. `quota_auto_resume_stale` fires when the limit reset while your computer slept for more than about 30 minutes; Claude Code then waits for you to press `Enter`. Both require v2.1.234 or later.